Sorting a steady stream of support tickets into categories calls for low cost per call and quick answers. Anthropic's current lineup has a model for such high-volume, latency-sensitive work, including classification, extraction and routing, priced from $0.10 per million input tokens and from $0.50 per million output tokens. No current model is cheaper or rated faster. That model is Claude Haiku 5.5, with Claude API ID `claude-haiku-5-5`. Its speed rating is relative to the other current models, so longer prompts, longer outputs or different thinking effort will change the latency observed.